**My JSON schema has `minLength` and `maximum` all over it. What do the Claude SDK helpers do with those for structured outputs?**

Most Claude SDK helpers rewrite a schema that uses features structured outputs doesn't support. The transformation makes four changes before the schema is sent:

1. Unsupported constraints such as `minimum`, `maximum`, `minLength` and `maxLength` are removed.
2. Each removed constraint is written into that field's description.
3. Every object gets `additionalProperties: false`.
4. String formats are filtered so that only supported ones remain.

So your `minLength` and `maximum` reach Claude as description text instead of as schema keywords. This applies to most helpers, not all of them. The Java SDK is different: it doesn't transform schemas, and its local schema validation rejects unsupported constraints.